**When a Remote Control server stops after its credential expires**

A `claude remote-control` server in Claude Code doesn't run indefinitely without a usable claude.ai login. Once the connection's credential has expired, a server that still can't sign in shuts down. Bringing it back means following the sign-in instruction in the second sentence of the renewal warning (`Remote Control could not renew this computer's connection`), such as running `claude /login`, and then rerunning `claude remote-control` in the terminal where it stopped. You can recognize this shutdown by an error that contains `Poll: Authentication failed (401)`.